**What does "Additional usage credits are required" mean in a Claude Code project? Is it the same as hitting my weekly limit?**

It's a different condition. In Claude Code Projects (public beta), this message appears when a thread or the project conversation made a request that your plan covers only with usage credits, and usage credits aren't turned on. One example is asking for a model your plan doesn't include, and another is asking for a context size it doesn't include. Usage credits need to be turned on or bought. Once they're available, send another message to retry the request.